**Putting paid and organic data on a common basis: three skills in Attribution PPC & Organic - Automations.app**

Attribution PPC & Organic - Automations.app is a plugin listed in the Claude marketplace at claude.com/marketplace/plugins, where it can be added to Claude. Its listing counts 16 skills, all read-only, and names six areas for them: paid and organic acquisition, attribution models, tracking QA, reporting reconciliation, incrementality and channel investment. PPC stands for pay-per-click advertising, and organic traffic is traffic that was not paid for.

Three of the skills deal with whether numbers are being measured on the same terms.

The first, `attribution-ads-ga4`, is meant for work in which Google Ads versus GA4 (Google Analytics 4) is the primary task. According to the listing, it compares the conversion action, the event, the counting method, the interaction-date and conversion-date columns, attribution eligibility and modeled inclusion.

Dates are also the concern of `attribution-conversion-lag`, which applies when conversion lag and cohort maturity are the main question. Conversion lag is the delay before a conversion happens, and a cohort is a group tracked together over time. The skill chooses one consistent date basis, either acquisition date or conversion date. It estimates maturation only from comparable historical cohorts that are available.

The third, `attribution-channel-economics`, covers blended acquisition economics. It calculates total paid spend, deduplicated so that the same spend is not counted twice. That total is expressed in the same currency and the same window as verified first-party outcomes, meaning results confirmed in the business's own data.